Finding no full report viewer after the Claude API skill has been extracted is normal and does not point to a broken install. Neither `build-report.mjs` nor the `lib/` directory that belongs to it is extracted with the skill. The missing file should not be hunted for in the user's project or copied in. A Claude app eval can still get its report, because one builder is present in every extraction: `build-report-lite.mjs`.